**Clear, delete and reset share one Python value**

Blanking a text field, removing a key and returning a setting to its default are separate outcomes, yet a Python update in the Claude Managed Agents beta requests each of them with `None`. The call below leaves the agent without a description and without the `team` metadata key. It also switches dynamic workflows on, since on is what `workflows` defaults to.

```python
cleared_agent = client.beta.agents.update(
    agent.id,
    description=None,
    metadata={"team": None},
    multiagent={"type": "multiagent_20261001", "workflows": None},
)

print(f"Description: {cleared_agent.description}")
```

The method doing the work is `client.beta.agents.update`.